**Tightening a session's spending limit midway**

A team that gave a Claude Managed Agents (beta) session a $20 cap can later cut it to $5, as long as the session's list cost (its consumption priced at public list rates) is still under $5. Increases are allowed too. The one requirement is that the new figure be strictly above the consumed cost. Otherwise the update returns a 400 error reading `budget.max_list_cost must be greater than the session's consumed list cost`. The field being changed is `max_list_cost` (`maxListCost` in Java and PHP, `MaxListCost` in C# and Go), whose `amount` is a string in cents, so $5 is `"500"`.